**The `kemory-setup` skill**

`kemory-setup` is a skill in the Kemory Plugin, the Claude marketplace plugin that provides persistent cross-session memory. It has two jobs. After the plugin is installed, it gets Kemory connected. It also diagnoses problems in three situations: when the `kemory_*` tools are missing, when the MCP (Model Context Protocol) server is unauthorised, and when context injection is silent.